A construction firm receives a letter from a subcontractor claiming unpaid invoices. The firm's deputy general counsel thinks the subcontractor walked off the job and owes the firm money instead, so she wants to answer with demands of her own.

In Anthropic's claude-for-legal repository, the litigation-legal plugin's `demand-received` skill triages incoming demand letters, and one of its hand-off paths covers this case: a counter-response sent as an outbound demand. When she chooses it, the skill tells Claude to hand off to `/demand-intake` and carry over three things:

- the counterparty, meaning the subcontractor
- context from the triage just completed
- the desired outcome, set as the response

This path is taken only on the basis of the triage recommendation and her confirmation. The `demand-received` skill sends nothing itself and stops at the triage decision; drafts are written in a separate skill, `demand-draft`.